Matching input and output prices do not make a model swap free of code changes. On Claude Sonnet 5.6, a Messages API request gets an error if it forces a tool call with tool choice `any` or `tool`, or if it edits earlier turns, and thinking has no off switch. A request with no effort setting (the control over how much the model thinks) receives `medium` in place of `high`. That list describes the migration from `claude-sonnet-5`, which is Claude Sonnet 5.